An engineer at a publishing house has a long style guide that many later Claude requests will reuse. To get it into the prompt cache ahead of time, he sends a throwaway request asking Claude to reply "OK" and then discards the answer.

The throwaway reply is unnecessary. In the Message Batches API (`POST /v1/messages/batches`), setting `max_tokens` to `0` in a request's `params` populates the prompt cache without generating a response. `max_tokens` normally sets the most tokens the model may generate, and `0` is its minimum value.

```json
"max_tokens": 0
```

He keeps the style guide in the request along with the required `model` and `messages` parameters and changes only this number. To mark what gets cached, he can use the top-level `cache_control` parameter, which applies a cache_control marker to the last cacheable block in the request.